**Briefing: the "Tokenomics on AWS" webinar**

"Tokenomics on AWS: Control and optimize your Claude spend" is a technical webinar from Anthropic and AWS. It is scheduled for October 21, 2026, from 10:00 to 11:00 AM PT, and its subject is how to optimize the cost of Claude on AWS.

*The premise.* Anthropic's description of the event starts from the claim that the price per token accounts for only part of what a customer pays to run Claude on AWS. The rest, Anthropic says, depends on how the customer sets Claude up. Three things are named as shaping the final bill:

- the default models
- the admin controls
- the way agents are built

Anthropic states that all three are under the customer's control, and the session is meant to show how to optimize cost on that basis.

*The format.* Anthropic and AWS will walk through two before-and-after cost comparisons. One deals with admin setup for Claude products on Amazon Bedrock. The other is addressed to builders who work on the Claude API.

*How the premise and the format fit together.* Default models and admin controls fall within the Amazon Bedrock comparison, which takes up admin setup, spend controls and default model settings. The agent side belongs to the Claude API comparison, which begins with an agent that already exists and looks at what it costs to complete a task.